**A win32 resolution failure when installing tau2-bench**

Dropping the `voice` extra from tau2-bench's `pyproject.toml` is the mitigation for a win32 dependency problem described in `TAU_BENCH_SETUP.md`, part of Anthropic's "Picking the Right Model" workshop. The same step is the guide's usual answer when a private PyPI mirror blocks a package from that extra. In the win32 case, the requirement that cannot be resolved for the platform is `livekit-agents>=1.5.0`.